**One agent, two `wag` credentials for two different MCP servers. Does it carry a single token for both? And what if a server rejects the token early?**

It holds two tokens. With workload authorization grants (beta, Claude Managed Agents), each agent gets its own access token for each credential. A different agent using those same credentials would get tokens of its own, while all sessions of one agent that use a credential share that agent's token for it.

Anthropic manages the lifecycle. It requests a token the first time a call needs one, and it requests a replacement when the token nears expiry or when the server answers with a 401. An early rejection with a 401 therefore triggers a request for a new token.